**Finding file uploads in a Claude Enterprise audit log export**

Uploads of files to Claude are visible to Organization Owners and Primary Owners on the Enterprise plan through audit logs, which an export aggregates for the past 180 days. The affected object is described in the `entity_info` column under the entity type `file`. The matching value in the `event` column, with a date added of 2024-09-04, is `file_uploaded`.